`stop_reason == "compaction"` confirms, in the Claude Python SDK, that a beta compaction request produced a summary. Below, `history[:2]` is summarized on `claude-fable-5-1` with the conversation's own `SYSTEM`, `THINKING` and `BETAS` (`compact-2026-09-04` and `thinking-binding-controls-2026-08-01`). The summary goes first in the rebuilt history, ahead of the kept turn. On the next response, `len(response.input_transformations or [])` counts dropped thinking blocks, and zero means the kept thinking held.

```python
summary = client.beta.messages.create(
    model="claude-fable-5-1",
    max_tokens=16000,
    system=SYSTEM,
    betas=BETAS,
    thinking=THINKING,
    messages=history[:2],
    compaction={"type": "summarize"},
)
if summary.stop_reason != "compaction":
    raise SystemExit(f"No summary: {summary.stop_reason}")

history = [
    {"role": "assistant", "content": summary.content},
    *history[2:],
    {"role": "user", "content": "What comes next?"},
]
```